**Picking or upgrading a Claude model with your own tasks**

A newer release may make each task cheaper or more expensive, and only a trial on your own tasks shows which. The number to record is cost per completed task, not the per-token price. The same measure applies when choosing among the newest models Anthropic measured for cost, which rise in both cost and capability in this order: Claude Haiku 5.5, then Claude Sonnet 5.5, then Claude Opus 5.5, then the frontier model, Claude Fable 5.2.